A control in claude.ai Security posture that falls short of its recommended value, or that a person has attested as `control_failed`, gets the result `failed`. One that meets its recommended value, or has a person's Completed or Accepted risk attestation in effect, gets `passed`. Every control, meaning a single recommended setting or practice, has exactly one result from a set of four: `passed`, `failed`, `not_attested`, and `descriptive`.